The API or client you plan to use determines which Amazon Bedrock offering of Claude applies. Code that calls `InvokeModel` or `Converse`, or that uses an SDK client such as `AnthropicBedrock`, belongs with `bedrock-runtime`, named Claude on Amazon Bedrock. Requests to the Messages API at the path `/anthropic/v1/messages` belong with `bedrock-mantle`, named Claude in Amazon Bedrock.